**Q: When the Read tool returns a text file in the TypeScript Agent SDK, how can I tell if I got the whole thing, and whether Edit will accept the file afterwards?**

Two optional fields on `file`, in the `"text"` variant of `FileReadOutput`, cover this. `truncatedByTokenCap` is true when a whole-file read was auto-paginated because it exceeded the token cap, which means `content` is only a partial first page. `notText` says why the `Edit` tool would refuse the file, and its value is `utf16be`, `utf32le`, `not_utf8`, `nul`, or `utf16le_odd_length`.

```typescript
import type { FileReadOutput } from "@anthropic-ai/claude-agent-sdk/sdk-tools";

function check(out: FileReadOutput) {
  if (out.type !== "text") return;
  if (out.file.truncatedByTokenCap) console.log("Partial first page");
  if (out.file.notText) console.log("Edit would refuse:", out.file.notText);
}
```